A credentialing specialist is asked where the confirmation of a doctor's identity and of the submitted codes came from. The Validation Checks section of the audit justification document, written by the Prior Authorization Review skill in the anthropics/healthcare repository, records three checks and names the source of each.

Provider Verification lists the NPI (the ordering provider's 10-digit number), verification status and provider details such as name, specialty, license state and active status, sourced from the NPI MCP Connector. Diagnosis Code Validation is a table of ICD-10 codes with descriptions, billable status and validation status, sourced from the ICD-10 MCP Connector. Procedure Code Validation is a table of CPT/HCPCS codes with descriptions and validation status, sourced from the CMS Physician Fee Schedule. All three appear in `outputs/audit_justification.md`.